**Remembering a handover between Claude API calls**

To have turn five go straight to the fallback entry that took over on turn four, the two requests need something in common. Otherwise the beta middleware that retries refused Claude requests on your listed models begins each call at the originally requested model. Python, TypeScript, C#, Java, PHP, and Ruby log a single warning in that case, and Go logs none. The shared object that changes this is `BetaFallbackState`. It records which entry in the fallback list took over, and requests that carry it start there.